A math tutoring app starts each session on Claude Opus 5, escalates hard proofs to Claude Fable 5.2, and returns to the first model for follow-up questions. The developer wants to know whether the reasoning built up in a session survives each handoff.

It survives in one direction only. Claude Fable 5.2 reads Claude Opus 5's `thinking` blocks, so a conversation that moves from `claude-opus-5` onto `claude-fable-5-2` keeps its earlier reasoning.

Going back is different, since Claude Opus 5 can't read blocks that Claude Fable 5.2 produced. The switch raises no error: the Messages API drops those blocks before the model receives them, the request succeeds, and the dropped blocks aren't billed. The consequence is that turns after the return run on Claude Opus 5 without Claude Fable 5.2's reasoning about the proof. If follow-up questions depend on that reasoning, the app can keep the session on `claude-fable-5-2`.